# Decision guide: which Steward option fits a repository?

Each repository has its own setting for when PR Steward starts. PR Steward pushes commits to pull requests to address review feedback, and attempts to fix failing checks and resolve merge conflicts. To reach the setting, open the **Claude Ship** page in your Claude organization settings, click **Edit** next to the repository, and open the **Steward** menu.

**You want people to request it case by case.** Choose **Manual (@claude steward)**. Someone with write access either comments `@claude steward` or applies the `claude-pr-steward-watching` label. Those requests can start PR Steward on a draft, but they can't start it on the other pull requests that PR Steward skips. One exception applies to the "only on request" pattern: a developer who selects **Act on its own** also gets PR Steward starting on their pull requests in a Manual repository.

**You want it to start by itself.** Choose **On**. PR Steward starts when an eligible pull request is opened, reopened, or marked ready for review. A pull request that was already open is picked up at its next push, provided PR Steward hasn't started on it before. Pull requests from a listed bot, meaning a bot named in the repository's `.claude/skills/steward/SKILL.md` file, follow a narrower rule: PR Steward starts only after a check fails or when someone asks.

**You want automatic starts before a pull request leaves draft.** Choose **On (including drafts)**. It behaves like **On** and covers draft pull requests as well.

**You don't want it in this repository.** Choose **Off**, and PR Steward doesn't start there.